**Q: Our triage rated a feature high-risk. Does that mean the privacy-legal plugin's PIA can never come out lower?**

Not quite. It can come out lower, but only with an explanation. The `pia-generation` skill in anthropics/claude-for-legal carries severity from upstream outputs as a floor, following the privacy-legal plugin's cross-skill severity floor rule, found under `## Shared guardrails` in `~/.claude/plugins/config/claude-for-legal/privacy-legal/CLAUDE.md`. In practice, an activity that a `use-case-triage` rated high-risk cannot become a Privacy Impact Assessment (PIA) that concludes low-risk without stating why and what changed. The rule blocks an unexplained downgrade, while a stated reason for the change satisfies it.